The servers that run a weather balloon research group's agents sit in a field station, and their clocks have drifted almost a minute from the login server's.

That drift has to be fixed before Keycloak is set up to accept workload authorization grants from a self-hosted Claude Managed Agents deployment. The clocks on Keycloak and on the deployment's servers must differ by less than 30 seconds. In later testing, when a call that must work gets an `answer` of `invalid_client` or `invalid_grant` in the session's deployment log, the clocks can be the cause.

The group also confirms the other prerequisites. Keycloak must be at an `https` URL with no redirect. The deployment's issuer URL and key set file must be available, along with the MCP server's exact URL and scope names.